The Claude Messages API caps the speed at which usage can grow, and this cap is called a ramp limit. A call to `POST /v1/messages` that would go over it is turned away with status 429. The right response is to wait for the time in the `retry-after` header and then send the request again. In the error body, the condition is labeled `ramp_limit_exceeded`.